# `effort` and `permissionMode` on `AgentDefinition` (Python Agent SDK)

`effort` and `permissionMode` are optional `AgentDefinition` fields in the Python Agent SDK. `effort` sets the subagent's reasoning effort and accepts either a named `EffortLevel`, such as `"low"`, `"medium"` or `"high"`, or an integer. `permissionMode` takes a `PermissionMode` value and sets the permission mode for tool execution within that agent. The subagent inheritance rules decide when that mode applies.

```python
from claude_agent_sdk import AgentDefinition

agent = AgentDefinition(
    description="Reviews code changes",
    prompt="You are a code reviewer.",
    effort="high",
    permissionMode="plan",
)
```